Ben is writing onboarding notes for new hires and reaches the line that tells them how to get the team's greeting plugin for Claude Code. The team's catalog is already registered on his machine, but he can't tell what exactly to type after the word "install."

Claude Code identifies a plugin from a marketplace, the catalog defined by a `.claude-plugin/marketplace.json` file, by an install id. The id is the plugin entry's `name`, then an `@`, then the marketplace's `name`. Both values come from `marketplace.json`. Ben's entry is named `my-first-plugin` and the marketplace is named `my-marketplace`, so his notes give this command:

```bash
claude plugin install my-first-plugin@my-marketplace
```

In a terminal, it prints `✔ Installed plugin: my-first-plugin@my-marketplace (scope: user)`. Ben adds that line to the notes so that new hires can recognize a successful install.